**I was away from Claude development in early September 2025. Which new tools did I miss around then?**

Two tools arrived in beta within about a week of each other. On September 2, 2025, Anthropic launched v2 of the code execution tool. It replaced the original Python-only tool with Bash command execution and direct file manipulation. Eight days later, on September 10, 2025, the web fetch tool launched, allowing Claude to retrieve full content from specified webpages and PDF documents. They address different needs: code execution v2 was for running commands and working with files, while web fetch was for bringing in the content of a page or PDF that had been specified.